**Our internal assistant on the Claude API starts every request with a huge fixed context: about eighty tools plus a style guide for each report type. What should we move where?**

Those are two problems with two features. The eighty tools call for tool search, meant for agents with many tools of which only a few matter per request: Claude searches the set and loads just the relevant schemas. The style guides call for Skills, meant for task-specific instructions that Claude should load only when relevant. Each guide becomes a folder with a `SKILL.md`; its description stays in context by default, and Claude reads the full file when the task calls for it.

Both shrink the fixed context by loading detail on demand.